**Triage table: a Claude fallback request is rejected**

Fallback sends a request that one Claude model refused to a second model, either through the `fallbacks` field or through a retry that you send. When that step is rejected, find the row that describes the request.

| What the request contained | Likely cause | Fix |
| --- | --- | --- |
| A `fallbacks` list on Claude Haiku 5.5 | This model has no server-side fallback, so a list returns a 400 error | Remove the list and retry in your own code |
| A list entry that suits the previous entry | Entries are checked against the requested model's permitted fallbacks only | Rebuild the list from the requested model's set |
| A permitted model that you can't access | An inaccessible model counts as not permitted | Drop the entry |
| Forced tool use, retried on Claude Sonnet 5.5 | Claude Haiku 5.5 accepts it, and Claude Sonnet 5.5 rejects it | Remove it from the retry |
| A per-message effort message plus a credit token, retried on Claude Opus 4.8, with a 400 error for that message | Claude Opus 4.8 lacks per-message effort | Leave out both the message and the token |

Switching Claude Haiku 5.5 to `fallbacks: "default"` doesn't produce an answer, because a declined request stays declined. The model has no fallback credit either, so a retry after its refusal pays the full price of writing the fallback model's cache.

The last row describes a second attempt. On Claude Opus 4.8, a retry with a credit token (the token that redeems fallback credit) first keeps the per-message effort message. A retry with no token omits it from the start.

For a failure that matches no row, review each model-dependent field, since the fallback model validates your retry like any other request.